A statistics-homework helper detects non-answers by searching replies for phrases like "I can't." The trick misses replies that are simply empty. The product runs on Claude Models on Google Cloud, with one deployment Anthropic managed and another Google managed.

Empty replies can be classifier refusals: a safety check declined the request, and the Messages API returned HTTP 200 with `stop_reason` set to `refusal`. Testing that field catches what the phrase search can't. An answer that declines in ordinary text is a different kind of decline and doesn't trigger fallback, which means resending the request to another model.

One list covers both Google Cloud deployments. Messages API refusals are available for twelve models: Claude Fable 5.2, Claude Mythos 5.2, Claude Fable 5.1, Claude Mythos 5.1, Claude Fable 5, Claude Mythos 5, Claude Opus 5.6, Claude Opus 5.5, Claude Opus 5, Claude Sonnet 5.6, Claude Sonnet 5.5 and Claude Haiku 5.5.